**Q: I overwrote a skill file on our server an hour ago. Colleagues with Claude for Word already open still get the old behavior, and there's nothing in our logs. What did I miss?**

Check whether you updated the entry's `sha256`, the file's SHA-256 hash in the `skills` array from your bootstrap endpoint. In a third-party deployment of Claude for M365, if you change or remove a file and leave its `sha256` as it was, panes that already hold the skill don't notice.

Each such pane keeps the copy that matched the `sha256` and sends no warning log record until the pane loads again, which explains your quiet logs. Update the `sha256` whenever the file changes. The add-in also refuses a downloaded file that doesn't match the hash.